**Domestic Work and the Problem of Negotiating Alone**

The National Domestic Workers Alliance (NDWA) works for the respect, recognition, and rights of nannies, house cleaners, and home care workers. It was 19 years old when Anthropic published a case study about it, and by then it had built a community of roughly 400,000 workers. The Economic Policy Institute estimates the whole workforce at 2.2 million people, most of them women and many of them immigrants.

Isolation defines the job, according to the case study. A domestic worker is usually the only worker in the workplace, with no HR department, no manager to escalate to, and no coworkers to compare notes with. For decades, domestic work also sat outside many basic labor protections, such as minimum wage and social security. Some of that has changed, but each individual worker still has to enforce those protections or negotiate for anything above the legal minimum.

Ai-jen Poo, NDWA's president and co-founder, described a "wild west" with no clear work agreements and little job security. "Every time you're asking for something, you are risking potentially losing your job," she said. NDWA spent decades responding with know-your-rights trainings, sample contracts, and one-on-one guidance, yet that help cannot always reach a worker at the moment of greatest need, when the worker is alone and unsure, often late at night.

Ask Aya, NDWA's AI support tool built on Claude, addresses that gap. It offers help in English or Spanish at any hour, and a built-in handoff connects a worker to a trusted human expert for high-stakes questions. The case study lists NDWA as a small North American organization that uses Claude for Nonprofits, in the Beneficial Deployments category.